**Q: Windsurf has vanished from the `/ide` menu in Claude Code, and there's something called Devin Desktop instead. Same editor under a new name?**

Yes, it is the same editor. Claude Code 2.1.162 renamed Windsurf to Devin Desktop, following the editor's own rebrand. The new name appears in three places in Claude Code: the `/ide` menu, `/terminal-setup` and `/scroll-speed`. If you are on 2.1.162 or later and are looking for Windsurf in any of those, Devin Desktop is the name to look for. Versions before 2.1.162 used the Windsurf name in those same three places.